A chief executive preparing a board update asks whether the company's AI tool can simply confirm that no patent stands in the way of next quarter's launch.

The `/ip-legal:fto-triage` skill in Anthropic's claude-for-legal ip-legal plugin will not give that confirmation. It lists issuing a freedom-to-operate (FTO) opinion among the things it does not do, adds "Ever," and calls this the loudest guardrail in the plugin. The skill explains that a formal FTO opinion requires a comprehensive search, full claim construction, and element-by-element infringement analysis by registered patent counsel. A "no obvious blocking patents" result means only that the triage didn't find one, and it does not mean the product is clear. The executive can receive a structured first look at potentially blocking patents, but the skill never concludes that a product is clear to launch.